The MIT License continues to cover older releases of the Claude API SDKs and the `ant` CLI, meaning those from before the first versions that use API version `2026-10-21`. Starting with those first versions, the license is the Apache License, Version 2.0. For the CLI the switch comes at 2.0.0, and for the Python `anthropic` package also at 2.0.0. No code changes are needed. If you track the licenses of your dependencies, update the entries when you upgrade.